**Presentation: The Three Practices That Shape What Claude Sees**

Of the practices for effective tool use on the Claude API, three deal with how tools are presented to Claude: detailed descriptions, specific tool names, and a limited, focused number of tools. A tool here is a user-defined capability declared with a name, a description and a JSON Schema for its inputs. A public library's assistant might declare this one:

```json
{
  "name": "search_library_catalog",
  "description": "Search the library catalog by book title. Call this when the user asks whether the library owns a particular book. Pass the title as the user wrote it.",
  "input_schema": {
    "type": "object",
    "properties": {
      "title": {
        "type": "string",
        "description": "Title of the book, e.g., Middlemarch"
      }
    },
    "required": ["title"]
  }
}
```

*The description.* Claude leans heavily on this text to answer two questions: when the tool should be used, and how to use it. In the library tool, the second sentence states the occasion for a call and the third explains what to pass. A description should be detailed enough to cover both, and each property should carry a description of its own.

*The name.* Specific names are preferred to generic ones, so `get_current_weather` is a better name than `weather`. By the same reasoning, the library tool is called `search_library_catalog` and not `catalog`.

*The count.* The third practice applies to the whole set and not to any single definition. Offering too many tools in a request can confuse the model, so the set should stay focused. The library assistant needs tools for its catalog questions, and unrelated tools are better left out of its requests.